**Q: A teammate wrote `scheduler:delete:delete_schedule` in our Zoom config. It looks like a typo with "delete" twice, but I think it's the real name. Is it?**

It is the real name. Zoom Scheduler's schedules endpoints repeat the operation inside the resource part of the granular OAuth scope. The Zoom plugin in Anthropic's knowledge-work-plugins repository lists the full set:

```
List schedules     scheduler:read:list_schedule
Get schedules      scheduler:read:get_schedule
Insert schedules   scheduler:write:insert_schedule
Patch schedules    scheduler:update:patch_schedule
Delete schedules   scheduler:delete:delete_schedule
```

Each can also carry an `:admin` suffix, giving `scheduler:delete:delete_schedule:admin`, for example. Availability scopes in Zoom Scheduler are named more simply: deleting availability is `scheduler:delete:availability`, with no repeated verb.